**Q: `stop_details.recommended_model` is sometimes a model name, sometimes null. Meaning?**

With the Claude API's server-side fallback beta, which retries a refusal on another model, that field narrows down why no retry took place. When the fallback model was rate limited or overloaded, the refusal's `stop_details.recommended_model` names that fallback model.

A `null` value goes with five other causes: a workspace rate limit of 0 blocking the fallback model, a refusal category that is excluded, default routing having no model for the category, a tool-use block left open in a stream, and a declined compaction summary. Among those six causes, then, a model name points to rate limiting or overload, while `null` alone doesn't tell you which of the remaining five applied.